**Q: Can I give a tool a friendlier name on the agent than the function has in my worker? I'm still learning how the two sides connect.**

Keep them identical. In Claude Managed Agents (beta), the `name` in the agent's declaration must match the tool that your self-hosted sandbox worker registers. Put the friendly wording in `description`. The declaration is an entry in the agent's `tools` with `"type": "custom"`, a `name`, a `description` and an `input_schema`:

```json
{
  "type": "custom",
  "name": "get_order_status",
  "description": "Look up an order in the internal fulfillment system by order ID.",
  "input_schema": {
    "type": "object",
    "properties": {
      "order_id": { "type": "string", "description": "The order ID" }
    },
    "required": ["order_id"]
  }
}
```

Here `input_schema` is an object schema whose `properties` describe the arguments and whose `required` list names the mandatory ones. The worker must register a tool called `get_order_status`.